**Claude Console controls for web search and web fetch**

The Claude Console lets an administrator turn off web search or web fetch, or restrict their domains, on its **Capabilities** page (https://platform.claude.com/settings/capabilities). These settings also apply in Claude Managed Agents (beta) sessions. Calls to a tool that is turned off return an error result to the agent, and the session continues. When domain restrictions are set, a search result or fetched URL must pass the organization's restrictions and the tool's own domain lists.